New to the team at a music-lesson marketplace, a developer opens the policy on the company's AWS KMS key and sees an AWS account number she doesn't recognize. She wants to know who it is and what it may do.

The entry belongs to `AllowAnthropicCMEKCrypto`, the statement used with Anthropic's customer-managed encryption keys (CMEK). In the workspace-limited version, it allows two actions, `kms:Encrypt` and `kms:Decrypt`, to one principal, the role `anthropic-cmek-client-us` in account `915198916910`, with `Resource` set to `"*"`:

```json
"Effect": "Allow",
"Principal": {
  "AWS": "arn:aws:iam::915198916910:role/anthropic-cmek-client-us"
},
"Action": ["kms:Encrypt", "kms:Decrypt"],
"Resource": "*"
```

These lines don't say which Claude workspaces may use the key. That limit sits in the statement's `Condition` block, which matches the Anthropic organization ID on `kms:EncryptionContext:anthropic:org_uuid` and the workspaces' compartment IDs on `kms:EncryptionContext:anthropic:compartment_uuid`.